Claude Science, described in Anthropic's case study on Bristol Myers Squibb (BMS) as newly announced, was something BMS teams were already exploring as a way to move faster across early-stage discovery. Separately, BMS scientists were using Claude to connect lab notebooks and past studies. This let them find drug discovery opportunities and pursue investigations faster, across a broader span of data.